**Why not keep every Claude model running forever?**

*If people still want to use an older model, what does Anthropic gain by turning it off? And is it deleted afterward?*

The stated reason is capacity: Anthropic currently deprecates and retires models to ensure capacity for new releases.

Anthropic acknowledges three downsides. Users who value a specific model have to migrate to new versions. Researchers lose access for ongoing and comparative studies. Retirement also introduces safety- and model welfare-related risks.

On deletion, Anthropic has committed to long-term preservation of model weights, along with other mitigating measures described in "Commitments on Model Deprecation and Preservation" (https://www.anthropic.com/research/deprecation-commitments). It also hopes to make past models publicly available again at some point. For now, a Retired model is unavailable and requests to it fail.